**A template line that no call can satisfy**

Every key policy at a travel-itinerary company is generated from a shared template, which adds a condition on the calling account. When a developer attaches one such key to her workspace on Claude Platform on AWS, the attach fails.

The added condition is `aws:SourceAccount`, and it is incompatible with customer-managed encryption keys (CMEK) on Claude Platform on AWS. Anthropic's calls to the key send only the source ARN, so a policy with that condition makes attaching fail.

She should delete `aws:SourceAccount` from both service principal statements in the key policy, since fixing just one leaves the job half done. The `aws:SourceArn` condition stays in place. Because Claude Platform on AWS has no **Verify** step, she learns whether the edit worked by attaching the key again.